The owner of a small landscaping company wants his crew to pick a good cause to support this year. His employees have very different interests, so he doubts that a short, hand-picked list of charities would include something each of them cares about. Before he connects any search tool to Claude, he wants to know how large a pool of organizations it draws from and whether those organizations have been checked.

The Claude marketplace listing for the Benevity plugin answers both questions. According to that listing, the plugin searches Benevity's database of more than 2.3 million verified nonprofits. The database is Benevity's own, and the listing describes the organizations in it as trusted causes to donate to or volunteer with. He can read the figure at claude.com/marketplace/plugins/benevity, where the "Add to Claude" link also appears.